**A Claude Tag disconnect message can remove itself**

The disconnect message that Claude Tag posts in a Slack thread, beginning "I got disconnected partway through and may not have finished" or "I lost my connection", isn't always permanent. It reports that the machine running the session stopped mid-turn. If that same machine comes back, Claude deletes the message from the thread, and you don't need to take any action. A restart on a fresh machine is handled differently: the message is edited instead.